**Tabbing to the Claude button shows an outline and a box-shadow. What's each one, and do they grow on a larger button?**

Both come from one rule in the Claude button CSS:

```css
.claude-button:focus-visible {
  outline: 2px solid var(--claude-button-text);
  outline-offset: 2px;
  box-shadow: 0 0 0 2px var(--claude-button-fill);
}
```

The outline is 2 pixels wide, drawn in the text color, and sits 2 pixels out from the button. The `box-shadow` is a 2-pixel ring around the button in its fill color. Raising `font-size` doesn't change these values: the focus outline and the border are the two sizes that don't scale. The rule covers the sign-in and Linked billing buttons alike. Claude Platform OAuth is a prerelease Beta Service that can change and might not be suitable for production.